**Q: To attach a Claude Tag Bundle to a channel from Python, I just pass the channel ID that I copy out of Slack, right?**

Slack's own channel ID is the wrong value. The Claude Tag API identifies a channel by a separate ID starting with `slch_`, which exists only once the channel is set up. Find that first. Then pass the ID of the Bundle (the named set of access, prefixed `capp_`) and a `slack_channel` target:

```python
client = anthropic.Anthropic()

target = client.beta.organization.claude_tag.bundles.targets.create(
    "capp_011CZkZjLP1cWxj5EtMmdgbq",
    target={
        "type": "slack_channel",
        "slack_channel_id": "slch_011CZkZmRt4vNq8sHbYw2KdX",
    },
)
```

Your Enterprise Admin API key needs `write:claude_tag`. The API is a beta limited to Claude Enterprise organizations.